**Q: Does Claude for M365 record whether I clicked or used the keyboard on a permission prompt?**

It does, on one metric. The metric that counts answered permission prompts, which the add-in sends to Anthropic, sorts each answer into one of three sources: a mouse, finger, or pen; a key pressed on one of the prompt's buttons; or a key pressed elsewhere in the add-in's pane. It also says whether the Enter key was pressed while the prompt was open and no control in the pane had the keyboard's focus.

These are fixed values and never the prompt's text. No other metric carries how a prompt was answered or whether Enter was pressed, and usage events don't carry them either.